**Reading order for a team that runs several Claude models**

*Our product calls Claude Opus 5.6, Claude Sonnet 5.5 and Claude Haiku 5.5. Can we read the general prompting advice once and be done?*

Start with the page for each model, and apply the general techniques after that. All three of your models have a dedicated prompting guide that describes where that model behaves differently. Dedicated guides exist for Claude Fable 5.2, Fable 5.1 and Fable 5; Claude Sonnet 5.6, Sonnet 5.5 and Sonnet 5; Claude Opus 5.6, Opus 5.5, Opus 5 and Opus 4.8; and Claude Haiku 5.5. For your stack, that means three model guides first, followed by the general techniques in Anthropic's "Prompting best practices" guide.